Leila coordinates several assistants for a property management firm and keeps a notes file recording what each one is called, what it does, what instructions it follows and which building it serves. The file keeps falling out of date.

With Create Agent (`POST /v1/agents`, in the Claude API's Managed Agents beta, header `anthropic-beta: managed-agents-2026-04-01`), those details go into the agent itself. The `system` field takes the system prompt, meaning the agent's standing instructions, as a string. The `name` and `description` fields label the agent. The `metadata` field carries key-value pairs, such as `{"foo": "bar"}`.

```json
{
  "model": "claude-opus-5-5",
  "name": "Maintenance Triage",
  "description": "Sorts tenant repair requests.",
  "system": "You sort repair requests by urgency.",
  "metadata": {"building": "north"}
}
```

Leila chose the `building` key herself to replace a column in her notes.